`forceLoginOrgUUID` and `allowedAdminConsoleOrgUUIDs` are keys for a computer's managed settings, and either one limits a developer's ability to switch organizations in Claude Code in the terminal. When a computer has no managed settings, the developer can sign in to a different organization that also manages Claude Code from the Enterprise Admin Console. That other organization's settings then replace yours, and its OpenTelemetry collector is used in place of your own.